# How to deploy the sample Claude Desktop policy on macOS

These steps are for an administrator who prepares Macs to run Cowork (local mode), meaning local Cowork sessions in Claude Desktop, under the HIPAA configuration. The keys come from Anthropic's sample policy, which is a recommended starting point that your organization must judge against its own needs.

1. Ask an Owner of your Claude organization for the organization ID. An Owner can copy it from claude.ai admin settings at claude.ai/admin-settings/organization.
2. Add these keys to a configuration profile for the `com.anthropic.claudefordesktop` preference domain, with your ID in place of the placeholder. The sample writes each value as a string, `false` and `[]` included:

```xml
<key>forceLoginOrgUUID</key>
<string>xxxxxxxx-xxxx-xxxx-xxxx-xxxxxxxxxxxx</string>
<key>isLocalDevMcpEnabled</key>
<string>false</string>
<key>isDesktopExtensionEnabled</key>
<string>false</string>
<key>otlpContentCapture</key>
<string>[]</string>
```

3. Install the profile with your device management tool.
4. On a managed Mac, quit Claude Desktop and open it again. The app applies these keys when it starts, so restart it before any check.
5. Test `forceLoginOrgUUID` by signing in with an account that isn't in your organization. Claude Desktop should show "This account is not approved by your enterprise admin", a page from which that person can only log out. A member of your organization gets a different result: after sign-in, Claude Desktop switches them to your organization.
6. Test `otlpContentCapture` by running a Cowork task. Cowork monitoring sends events to the OpenTelemetry collector that your organization sets up. Read what the collector received, and confirm that it holds no prompt text, model responses or tool inputs.